Bringing Medidata's clinical trial platform data to a Claude team is a task for the Organization Owner on Claude Team and Enterprise plans. The owner starts in Admin settings, opens Connectors, and clicks "Browse connectors". Selecting "Medidata" and then clicking "Add to your team" adds the Medidata connector. This admin path differs from the one for individual users, who connect from Settings > Connectors instead.